**Which login and which SQL for the database swap?**

*First time restoring self-hosted Claude Managed Agents on Kubernetes. Everything is stopped and the backup sits in `<database>_restored`. Do I connect to my app database to rename it?*

Connect to the `postgres` database instead, using a database administrator login. Move the current database aside, then give the restored one its name:

```sql
ALTER DATABASE <database> RENAME TO <database>_upgraded;
ALTER DATABASE <database>_restored RENAME TO <database>;
```

Here `<database>` is the name in your server's connection string. A rename can fail because a database is in use. In that case, look at `pg_stat_activity`, close the connections it shows (a connection pooler's are one example), and run each failed statement again.